Brand Voice is a plugin listed in the Claude marketplace on claude.com. It does three jobs. First, it discovers a company's brand voice from documents and conversations that already exist. Second, it generates enforceable guidelines. Third, it validates AI-generated content against the tone and positioning that the company has established. Its marketplace listing sums this up as turning scattered brand materials into enforceable AI guardrails automatically.